An empty size limit on a Claude OpenTelemetry destination means the Claude API puts as much content into each span as it allows. The Console fills the limit in for you, based on the **Provider** you picked, and you can change the number to match what your observability platform accepts. This optional setting, **Maximum content size in MB**, is under **Advanced** and applies when the destination is set to **Full content** instead of **Metadata only**. That choice is made with **Span content** in the **Traces** section.